A stand-up bot for a distributed software team proposes meeting times, and it needs to know where each person is. The developer drafted an event with the timezone as a bare string and wants to confirm the shape before shipping.

In Claude Managed Agents, such context travels in a `system.message` event, which appends system-level context for this turn and later ones. Its `content` is a list of text items, each with a `type` and a `text`. The event goes in the `events` list of the Python SDK call:

```python
client.beta.sessions.events.send(
    session.id,
    events=[
        {
            "type": "system.message",
            "content": [
                {"type": "text", "text": "The user's current timezone is America/New_York."},
            ],
        },
    ],
)
```

`content` accepts 1 to 1000 text items, so working hours could be a second item in the same event, while an empty list falls below the minimum. The agent's primary model must support the event, as Claude Opus 4.8 and later do.